**Q: What does Claude Code say if I try `/schedule` while logged out completely? I remember getting some Enterprise message, which confused me because I had no API key.**

That memory matches older versions. Before v2.1.268, a signed-out Claude Code session showed the same Claude for Enterprise message that a Console API key produces. From v2.1.268 on, if you are fully signed out, with no API key or other credential, and feature-flag fetching is enabled, submitting `/schedule` shows:

```
/schedule requires a claude.ai subscription. Run /login to sign in with your claude.ai account.
```

The fix is the one it names: run `/login` and sign in with your claude.ai account. The `/schedule` command manages cloud scheduled tasks and requires a claude.ai subscription login.